**Q: For my Zoom Video SDK app in React Native, I was planning to drive the screen state from SDK events. Am I overdoing it, or is that the intended approach?**

That is the approach the `zoom-video-sdk-react-native` skill calls for. The skill, which ships in the partner-built Zoom plugin in anthropics/knowledge-work-plugins, says in its core notes: "Event-driven design is required for robust UI state." It presents this as a requirement, not an optional style.

An Event Handling Pattern example at `examples/event-handling-pattern.md` goes with that note, and the skill sums it up as "event listener to state routing", meaning event listeners are routed to state. Listeners also hold their own place in the skill's lifecycle, as the step between init and join.